**How to Watch a Regulator That Has No RSS Feed**

These steps apply to the reg-feed-watcher skill in the regulatory-legal plugin of Anthropic's claude-for-legal repository. They follow the skill's source catalog, a list of regulator feeds whose URLs were verified as of May 2026.

1. **Expect gaps, especially among US states.** The catalog calls its state coverage uneven, prioritizes states with active privacy or consumer protection enforcement, and notes that many state regulators publish HTML-only pages.

2. **Check whether the regulator is flagged.** No public RSS was located for the Attorneys General of New York, Illinois, Colorado, Connecticut, Virginia or Massachusetts, or for the New York Department of Financial Services (NYDFS).

3. **Apply the default.** For a state regulator without RSS, configure it as "manual" or set up web-page change detection, which reports when a page's content changes.

4. **Look for a page that can be scraped.** The New York Attorney General keeps a monthly archive at `ag.ny.gov/press-releases-for-month`, and the catalog considers it structured enough for scraping.

5. **Cover Ireland's DPC even without a feed.** The catalog describes the DPC as the lead data protection authority for most US tech firms and a critical source for GDPR enforcement against US companies. Its news page, `https://www.dataprotection.ie/en/news-media/latest-news`, had no public RSS located, and the catalog says it is worth a change-detection or email subscription.

6. **Use email where a feed was withdrawn.** ENISA, the entry for cybersecurity and NIS2 guidance, dropped its RSS feeds with its new website. Email alerts are the only option until its new subscription mechanism launches.